Priya maintains an internal assistant for a design agency and wants to know which whiteboard actions Claude could take in Zoom. She has a list of tool names from a colleague but no idea which server address it describes.

The Zoom plugin, a partner-built plugin in Anthropic's knowledge-work-plugins GitHub repository, answers this in its Whiteboard MCP tools reference. Whiteboard MCP is Zoom's MCP server for whiteboards, and the catalog is documented as the current result of `tools/list`, the request that returns a server's tools, from this endpoint:

```
https://mcp-us.zoom.us/mcp/whiteboard/streamable
```

Priya can therefore tie the catalog to one specific address. The word "current" matters too: the catalog records what that endpoint returned for `tools/list` when the Zoom plugin's reference was written.